**Runbook: connector sign-up fails after the dialog box goes live**

Scope: sign-up from your connector, where Claude shows a dialog box with **Continue with Claude** and **Use a different login** to people adding your listed connector. Signing in with Claude is a beta service. Use this runbook when the test from your live listing fails.

**Contain.** Contact Anthropic support and ask to have the dialog box turned off while you work on the cause.

**Diagnose.** Match what you observe to a row.

| Observation | Action |
| --- | --- |
| A form post leaves the browser on your page | Look for a `form-action` directive in your Content Security Policy, which can block the redirect. Allow `https://auth.claude.com` and the origin of Claude's `redirect_uri` there. |
| The person comes back and Claude's request has vanished | Use `SameSite=Lax` in place of `SameSite=Strict` on the session cookie. Where login resets the session, move the request into the new one. |
| Both dialog box options lead to the same result | Work through the three checks below in sequence. |

1. Is the browser logged in to your product? Your server might jump to your permission screen in both cases, so log out and try again.
2. Does your authorization URL set its own `idp_hint` value? Claude leaves out `idp_hint=claude` in that case. Report the existing value to Anthropic support.
3. Does your server read `idp_hint` at all? Review the code that handles it.

**Reset.** Before repeating the test as a new user, remove the connector from Claude, delete the test account from your product, and log out.